# Effective settings in the Claude Compliance API

What an administrator selects in the admin console and what an organization actually enforces are not always the same. The Compliance API endpoint "Get effective organization settings", `GET /v1/compliance/organizations/{organization_id}/settings`, reports the enforced side. An *effective* setting is the state in force once every policy has been applied. Limits that come from a member's role are outside its view.

## What is left out

The list drops settings that the organization's administrators have no power to change. A setting controlled by Anthropic policy falls in this group, and so does one that is not available to the organization.

## The exception: compliance arrangements

Settings that report a compliance arrangement with Anthropic are exempt from that rule. Which ones appear depends on the kind of organization:

| Reported for | Settings |
|---|---|
| Every organization | HIPAA compliance; Access Transparency (`access_transparency_enabled`) |
| Claude Console organizations | API zero data retention (`api_zero_data_retention_enabled`) |
| Claude Enterprise organizations | Claude Code zero data retention; customer-managed encryption keys (CMEK); US-only inference; HIPAA configuration for Claude Code and Cowork; unified HIPAA configuration (`hipaa_full_configuration_enabled`) |

Each of these says whether the arrangement exists at the organization level. A retention setting on a single workspace does not show up. For that reason `api_zero_data_retention_enabled`, which tells whether Anthropic has turned on zero data retention for the Claude Console organization, might not apply to a workspace that has a retention setting of its own. Similarly, `access_transparency_enabled` describes the whole organization, and a false value leaves open that Access Transparency is on for individual workspaces.